An aquarium-supply shop's assistant draws two notes from its owner. A hard question about why a reef tank's chemistry keeps drifting got a thin reply. Separately, the monthly bill looks high for a period filled mostly with "Is this filter in stock?"

Both notes are signals to adjust thinking, the reasoning Claude does before it answers. Shallow answers to hard questions are the quality signal. Paying for more reasoning than routine requests need is the cost signal.

On Claude Platform, effort changes how readily and how deeply Claude thinks. The developer raises it when answers are shallow and lowers it when routine requests cost too much or take too long. For a single hard or routine turn, thinking can be steered from the prompt. When neither signal appears and the app shows only answers, the default behavior can stay as it is.